**Our stacks are all named `<team>-<env>-<service>`. Can the EFS storage stack follow that, and could we rename the bucket later?**

Neither works. The Enterprise Frontier Safeguards (EFS) stack must be called `anthropic-storage-<RoleDigest value>`, where `RoleDigest` is the 20-character value in its role names. A mismatch raises an error about `Fn::Select` and changes nothing; use the right value in both places. An existing stack with another name cannot take the file, so leave it as it is and contact Anthropic.

If the digest itself is wrong and "Test setup" has not yet passed, delete the stack and its unused bucket, then deploy again. Later on, changing `BucketName`, `OrganizationId` or `UserProfileId` cuts off Anthropic's access to that bucket.